**Q: I'm writing a cleanup job for our Claude Enterprise org. The plan: list all Plugins, delete anything our pipeline didn't publish. A few belong to people who quit months ago. Will the API let me, and is the plan sound?**

The API will let you, but the plan is unsafe. The Delete Plugin endpoint of the Claude Plugins API, `DELETE /v1/organizations/plugins/{plugin_id}`, works on Plugins owned by the organization and on Plugins owned by a member, even a member who has already left, as long as the Plugin is in a `manual` marketplace.

The flaw is your selection rule. A Plugin that your pipeline doesn't recognize may have been added in claude.ai by a member or an administrator. Deletion is permanent and takes every version, so "my pipeline did not create it" should never be the only reason to delete one.